A gift-shop owner tracks sales in a system that connects to nothing and assumes she can only get a lesser report. She wants margin by product.

The report-builder skill in Anthropic's Small Business plugin treats uploaded files as a first-class mode, not a degraded one, because many owners have tool sprawl and no clean connector. When no connector covers a metric, Claude is told to ask plainly: "Export your sales report for the period and drop it here." It accepts CSV or XLSX and maps the header row's columns to the metrics in the report spec. If her file lacks costs, it names the gap instead of silently dropping the metric: "there's no cost column, so I can't compute margin". The column mapping goes into the saved spec for the next run, and she gets the same chat summary and workbook.